The contextual retrieval loop with reduced context, from Claude Academy's "Claude with Amazon Bedrock" course, processes every chunk of a document in Python. For each one it gathers the first `num_start_chunks` chunks and up to `num_prev_chunks` preceding chunks, and joins them with newlines. It passes the result to `add_context`, the example function that asks Claude for a situating snippet and prepends it to the chunk, then stores the output in the retriever.

```python
for i, chunk in enumerate(chunks):
    context_parts = []
    context_parts.extend(chunks[:min(num_start_chunks, len(chunks))])
    
    start_idx = max(0, i - num_prev_chunks)
    context_parts.extend(chunks[start_idx:i])
    
    context = "\n".join(context_parts)
    
    contextualized_chunk = add_context(chunk, context)
    retriever.add_document({"content": contextualized_chunk})
```